**Q: What actually happens to a platform in TRES when I flip `enabled` to true or false?**

In the TRES `setPlatformCollectionStatus` mutation, each value of the flag corresponds to a commit strategy. With `enabled: true`, the platform will be collected in commits, which is the FULL strategy. With `enabled: false`, the platform is fully skipped, which is SKIP_ALL.

An entry such as `{ platform: ARBITRUM, enabled: true }` therefore puts Arbitrum on FULL, and `{ platform: POLYGON, enabled: false }` puts Polygon on SKIP_ALL. The tres-settings-management skill in the TRES Finance plugin lists `commitStrategy: SKIP_ALL` among its high-risk settings, because it fully disables a platform's data pipeline.